A trainer at an architecture firm is building slides for staff who are leaving Claude Enterprise for Claude Desktop on the firm's own cloud provider. Her draft has one chapter for conversations and another for longer tasks, but on her test laptop the two appear as one experience.

What she sees is Unified Claude, which combines Chat and Cowork. Current versions of Claude Desktop turn it on by default, even where an admin turned Cowork off earlier, so she should base her screenshots and training on the Unified Claude layout.

If IT turns Unified Claude off, Chat and Cowork both go off, while Code isn't affected. One exception has an end date: where earlier settings leave only Code on, the newest versions keep it that way until December 17, 2026.